**Open-ended tools and the risk they bring: Outtake's Recon Agent**

Agent builders typically hand an agent a set of very specific, nuanced tools. Outtake, an AI cybersecurity company, took a broader approach with its Recon Agent, an autonomous cyber investigator built with Claude Code and the Claude Agent SDK and described in an Anthropic article dated July 22, 2026. The team gave the agent a filesystem and bash, so it can write, read and run code.

Two benefits follow. A filesystem gives a long-running agent memory that survives compaction, the condensing of its working context during a long session. The ability to run code also helps the agent respond to obstacles. Jack Hayford, engineering lead for Outtake's agent platform, called these powerful, open-ended capabilities "a huge step change." He said the team had seen plenty of cases where a tool failed, from a network hiccup for instance, and the agent found a workaround and carried on. He credited a harness that was strong enough and that left room to improvise. A harness is the environment of memory, tools, skills and guardrails around an agent.

The same tools raise the security stakes, because the Recon Agent carries them into adversarial environments. One threat there is prompt injection, in which content the agent encounters tries to take over its behavior. Outtake chose Claude partly for its strength against prompt injection, yet it still assumes the agent might get hijacked and engineers the surrounding system to contain the damage. Hayford said the most important problem to solve was building "a sort of blastbox" that hides the agent from sensitive internals without hindering it. Security differs with an agent's purpose, and not all agents are blastbox candidates.